A ticketing coordinator for a community theater launched ads for a new show two days ago. The campaign shows 0 impressions and has spent nothing, and opening night is approaching. He cannot tell whether the cause is the ad, the payment method or the account.

That situation matches `campaign-check`, a skill in the PaidSync plugin, which connects Claude to a user's own ad accounts. The skill is for use when a campaign is not spending or has 0 impressions, when an ad was disapproved, when an account is suspended, or when a payment failed. It applies on any platform, so it fits whether the theater advertises on Meta or Google Ads. For the next production, the coordinator can use the same skill earlier, since it also covers checking a campaign before launch.